The `anthropic-ratelimit-requests-` prefix marks the Claude API response headers about the request rate limit. There are three:

```
anthropic-ratelimit-requests-limit
anthropic-ratelimit-requests-remaining
anthropic-ratelimit-requests-reset
```

The first holds the maximum number of requests allowed within any rate limit period. The second counts the requests left before the client is rate limited. The third gives the time, in RFC 3339 format, when the request limit is fully replenished.